**Timeline: The Stages of Rogo's Work With Frontier Models**

Rogo is an AI platform for finance. In a customer Q&A with Anthropic, Head of Product Strib Walker described how its work had changed and where it was headed. He gave the order of these stages without dates.

**Early days.** The work was, in Walker's words, "proving frontier models could do serious finance work at all."

**As the underlying models matured.** Rogo's focus moved up the stack in three ways: orchestrating multiple models, building deeper firm-specific intelligence, and turning point capabilities into end-to-end agentic workflows.

**The arrival of Felix.** Walker said this trajectory led both to Felix and to a deeper integration of Claude into the platform. Felix is Rogo's agent orchestrator, which takes multi-step assignments such as decks, financial models, and documents from start to finish. It draws on several frontier models, and Claude is one of them.

**At the time of the Q&A.** The platform was handling over 50,000 queries a day across research, analysis, and artifact generation. Those queries came from more than 35,000 financial professionals at major banks, investment firms, and advisory practices. The integrated Anthropic models were Claude Opus 4.7 and Claude Sonnet 4.6.

**What Rogo said came next.** Walker said the company was extending Felix and the broader platform beyond material creation to "the full arc of a deal process, from origination through execution." He credited Claude's strengths in long-context reasoning and artifact generation as a part of what makes that possible, and said Rogo expected the workflows it takes on to get longer and more complex.